Ad-hoc requests that once waited in line behind data teams are now handled with Claude on Anthropic's business development team, alongside account book research and the drafting of replies to customers. These uses support the team's inbound and outbound work at scale. The description comes from John Albert, one of Anthropic's business development reps, in the article "How Anthropic's business development team uses Claude to run inbound and outbound at scale."